**Q: I've hit a 413 on a large Zoom Scribe upload and my app logged nothing, so I'm blaming our proxy. Correct? I'm also seeing a schema error in fast mode and a few missing transcripts in a batch.**

You are right about the proxy. The decision tree in the Scribe runbook of the partner-built Zoom plugin for Claude says that a fast mode `413 Request Entity Too Large` returned before the app logs anything is a reverse proxy limit, not Scribe. A schema error from fast mode means a wrong request body or wrong config fields. When transcripts are missing for only some files, inspect `/jobs/{jobId}/files` before re-submitting the whole batch.